Before a rollout meeting, a developer at an e-bike rental company prepares a slide showing 88% for the new Claude API kiosk helper. She knows the test cases are typed, one-question prompts in English, while riders at the kiosks ask follow-ups and often write in other languages. Rebuilding the tests before the meeting is not possible.

The number can still be shared, with the gaps stated first. Any obvious divergence between an eval and production should be named up front, whether it lies in the distribution of cases or in the interaction shape (single-turn versus long multi-turn or agentic). Readers can then calibrate how far the results transfer.

Her slide should open with a line such as: "Cases are single-turn and English only; kiosk traffic includes follow-ups and other languages." The 88% comes after that.